**What should my request builder change when a Claude conversation hops to another model? Right now I'm planning a per-model copy of the history.**

Skip the per-model copies. Send every model the same `messages` array with the `thinking` blocks left in; the Claude API leaves out whatever the current model cannot read. There is one exception: for a model that doesn't accept mid-conversation `role: "system"` messages, omit those messages from its requests.

Keep the preserved-thinking beta header and the `block_binding` field on the request across the switch as well. The `block_binding` object is accepted wherever the request's `thinking` type allows it, and on every model that runs the check, that type is `adaptive`. Each model in the route also needs a `thinking` setting it accepts.